**Subdomain** and **Path** are the fields in the Claude Console that direct an agent to an MCP server behind an MCP tunnel (research preview on Claude Platform). The quickstart sets them to `echo` and `mcp`. To reach them, open the Sessions page at `platform.claude.com/sessions`, click **Create session**, and pick **Create new agent** in the **Agent** dropdown. Under **MCP servers**, click **MCP server** and select the tunnel. After filling in both fields, select an environment and click **Create session**. A warning may state that the environment blocks MCP servers.